Installing a connection (an authenticated link to an external service) or a preset (a one-click integration template) for @Claude takes four steps, as listed in the `config-guide` skill of the claude-tag-troubleshoot plugin:

1. Open claude.ai → admin settings → **Claude in Slack**.
2. Select the identity profile that should carry the integration.
3. Open **Connections** (or **Presets**) and add the one that is needed.
4. Complete any provider consent flow if prompted.